Midway through a workday, Nadia wants more detailed logs from the proxy that her team's Claude Code sessions connect through. Several developers have long sessions running, and she hopes to switch the log level without disturbing them.

The self-hosted Agent Proxy reads its settings from environment variables when it starts. Changing a setting therefore takes two steps: edit the variable, then restart the proxy. In Nadia's case she sets `SELF_HOSTED_AGENT_PROXY_LOG_LEVEL` to `debug`, a value meant only for the time spent investigating a problem.

The risk lies in the length of the outage. If the proxy is down for longer than a runner's lease, that runner can exit and interrupt its sessions. Nadia double-checks the value first, because an invalid setting makes startup fail with exit status 2.